**Exercise: write the attribution code from a ticket**

*The ticket.* "Example Corp, known as `cust-123`, now buys Claude API access from us. Using the Python SDK, register them and send a first 'Hello' to `claude-opus-5-6` that is attributed to them."

*Background.* Attribution relies on a user profile, a one-time registration of an end customer that yields a `uprof_` ID. A company gets a single profile, not one per employee. On the Claude API, registering takes a Developer API key or a token with the `workspace:developer` scope, from a person or service account with the developer role or higher, and not an Admin API key.

*Solution.*

```python
profile = client.user_profiles.create(
    name="Example Corp",
    access_type="passthrough",
    external_user_details={"reference_id": "cust-123"},
)
message = client.messages.create(
    model="claude-opus-5-6",
    max_tokens=16000,
    messages=[{"role": "user", "content": "Hello"}],
    user_profile_id=profile.id,
)
```

*Grading points.*

- Two calls appear, in this order: one creates the profile and the other sends the message.
- `access_type` is `"passthrough"`, because the customer buys API access. Leaving it out would give the default, `application`, meant for a customer that uses your product.
- `"cust-123"` is the `reference_id` key within `external_user_details`. An answer that passes `reference_id` directly to `client.user_profiles.create` has the shape wrong, since `reference_id` does not sit at the top level the way `name` and `access_type` do.
- The message is tagged through the `user_profile_id` argument of `client.messages.create`, placed beside `model`, `max_tokens` and `messages`. Its value is `profile.id`, not `"cust-123"`.

*Follow-up.* How should the second message for Example Corp differ? It skips the first call. Profile creation isn't idempotent, so the ID is saved on the customer record and passed as `user_profile_id` on every request for that customer.